**Worked Example: From Prospecting to Outreach with the Common Room Connector for Claude**

This example follows a salesperson through three tasks that Common Room's listing in the Claude marketplace says its connector supports. The requests are illustrative.

**Step 1: Find new companies.** The salesperson wants companies that are net-new, meaning not yet among the team's accounts. The Common Room connector builds prospect lists of such companies using four criteria: industry, size, tech stack or location. A request might read, "Build a prospect list of net-new companies in my target industry and region."

**Step 2: Narrow the contacts.** Next the salesperson turns from companies to people. Contacts have their own four criteria, which are segment, role, lead score and website visits, and the connector can both filter and sort on them. The salesperson could ask, "Show the contacts in this segment, sorted by lead score."

**Step 3: Act on the selection.** With the contacts chosen, three kinds of action are available. The connector can enroll them in sequences or campaigns, add them to call lists, or export them to the user's CRM (customer relationship management system). Here the salesperson writes, "Enroll these contacts in our outreach sequence."

**Step 4: Confirm the outcome.** After the action, the connector lets the user check the result for every contact. The salesperson finishes by asking, "Show the result for each contact I just enrolled."